A Zoom OAuth app using PKCE (Proof Key for Code Exchange) needs a secret verifier and a challenge hashed from it, and two JavaScript expressions from the `crypto` module produce them:

```javascript
const crypto = require('crypto');

const verifier = crypto.randomBytes(32).toString('base64url');
const challenge = crypto.createHash('sha256').update(verifier).digest('base64url');
```

The first encodes 32 random bytes as base64url with no padding, and the second digests that string with SHA256. In the Zoom plugin's PKCE guide, part of Anthropic's anthropics/knowledge-work-plugins repository, these steps are wrapped in a function named `generatePKCE()` that returns the pair under the keys `code_verifier` and `code_challenge`.